To cut Claude API spend in a sensible order, a builder begins with preparation and then turns to prompt caching. Input token management follows, then agent-loop efficiency, then output token management. The Batch API is sixth, and model selection and effort is the seventh and final step. This sequence is the checklist in the Claude Cookbook's "Cost Optimization on the Claude API."